**Q: We migrated our Zoom Phone integration and now some call data comes back empty. I've maintained this thing for years, and my guess is that our code is still tied to the old field names. Plausible?**

Yes, that is the first check for missing data fields after migration in the Phone troubleshooting guide of the Zoom Plugin, a partner-built Claude plugin in anthropics/knowledge-work-plugins. Look at whether your code expects only the old fields, `call_logs` and `call_path`. Two other causes are worth ruling out as well. The guide says to see whether the endpoint path still points to legacy call log URLs, and whether your webhook processor supports `call_element_id` fields.